**`/contact_center/flows` and `/contact_center/flows/{flowId}`**

These two paths carry the basic flow operations of the Zoom Contact Center API. The collection path lists flows on GET and imports a flow on POST. The path with a `{flowId}` gets one flow on GET, edits it on PATCH and deletes it on DELETE. The Zoom plugin in Anthropic's knowledge-work-plugins repository records the operation IDs, the names given to each endpoint operation, as follows:

```
GET    /contact_center/flows            listFlows
POST   /contact_center/flows            ImportFlow
GET    /contact_center/flows/{flowId}   getAFlow
PATCH  /contact_center/flows/{flowId}   EditFlow
DELETE /contact_center/flows/{flowId}   DeleteFlow
```